Mei builds internal tools for a sales team. Her plan is to run a slow analytics job whenever a customer call ends and to reply to the incoming notification only once the job is finished. She wonders how long she can keep the sender waiting.

The webhook server example in the Zoom plugin, kept in Anthropic's knowledge-work-plugins repository, states the limit: a Zoom webhook endpoint should always respond with HTTP 200 within 3 seconds. A webhook here is the POST request Zoom sends when an event occurs. The basic handler ends this way:

```javascript
// Always respond with 200 within 3 seconds
res.status(200).send();
```

A job that outlasts those 3 seconds cannot sit in front of the reply. The example's complete production server deals with this by passing the event to its handler inside `setImmediate` and responding immediately, and Mei can follow the same pattern.